**We built a Claude usage exporter against `/v1/organizations/usage_report/messages` a while back. Is there a newer API, and do we gain anything by moving?**

There is one: the Usage and Cost Analytics API. Your exporter calls the Usage and Cost API, which is now a legacy API, though still supported for Claude Console organizations. The newer API covers both usage and cost and lets you group and filter along more dimensions, which is the practical gain. Keep in mind that it is in beta. Existing integrations like yours can be migrated to it, and Anthropic publishes a guide named "Migrate from the Usage and Cost API" for that move. Anything you build from scratch should target the Usage and Cost Analytics API from the start.